**The claude-quickstarts `agents` project as a backbone**

The `agents` project in anthropics/claude-quickstarts is described in its README as a backbone that "simply gets you started with fundamentals", and its authors say that they remain "deliberately unopinionated". Three directions for building on this Claude API agent foundation are named there: adding domain-specific tools, optimizing performance, and implementing custom response handling.